**Q: Has Anthropic written anything practical on using Claude to find and fix security bugs in a codebase?**

Yes. On May 27, 2026, Anthropic published a guide called "Using LLMs to secure source code." It shares best practices for working with Claude Opus across the whole job: building a threat model (a definition of what counts as a vulnerability in your system), discovering vulnerabilities in your codebase, and then verifying, triaging and patching them. The guide comes with an accompanying repo that holds two kinds of material: skills for interactive workflows and a demo harness for autonomous scanning. Anthropic says in the guide that it doesn't have all the answers, and that it is sharing how teams have scaled discovery and what has helped in the later stages.